**One of our engineers is in two teams' groups. Which upstream does the Claude apps gateway use for her?**

The gateway follows the order in `gateway.yaml`, skipping upstreams her identity provider groups don't allow. Suppose the file lists `bedrock-payments` with `groups: [payments-eng]`, then `bedrock-search` with `groups: [search-eng]`, then `bedrock-shared` with no `groups` list. Each developer starts at the first upstream shown and moves on at failover:

| Developer's groups | Order tried |
| - | - |
| `payments-eng` | `bedrock-payments`, `bedrock-shared` |
| `search-eng` | `bedrock-search`, `bedrock-shared` |
| Both | `bedrock-payments`, `bedrock-search`, `bedrock-shared` |
| Neither | `bedrock-shared` |

In that layout your engineer starts on `bedrock-payments` because it comes first. Group-based routing requires Claude Code v2.1.314 or later on every gateway replica.